**Auditing a repository before adopting a model with preserved thinking**

On models such as Claude Fable 5.1 or Claude Opus 5.5, a request can get a 400 error if `system`, `tools`, or a prior message differs from what a thinking block originally followed. Those between-request edits are what an audit should locate and fix. Claude Code can do the checking. Update it, then use the prompt in the repository where requests are built:

```text
claude update
```

```text
/claude-api preserved-thinking-migration
```